**Your retention changes didn't save: check the bucket**

When a save on a workspace's Data retention page stops entirely, Anthropic may have refused the bucket chosen for Transcripts and Safety Cases. Saving triggers a check that the bucket is set up for those files. This applies on Claude Platform under Enterprise Frontier Safeguards (EFS, beta), and the setting being checked is **Safety Case and Transcript storage**. A related problem is the setting being absent with the **Enterprise Frontier Safeguards** card selected, which is a case for your Anthropic account team.